An `x-server-mounts` entry in `docker-compose.yml` makes a credential file available to the self-hosted Claude Managed Agents server container. Place the file beside `docker-compose.yml` and add a line to the list:

```yaml
- ./gcp-key.json:/etc/cma-server/gcp-key.json:ro
```

The part after the first colon, `/etc/cma-server/gcp-key.json`, is the file's path inside the container. Give that path as the variable's value in `.env`, or as the value of the setting that names the file, and run `docker compose up -d`. The entry has to be added again after an upgrade replaces `docker-compose.yml`.